**Telling Console and claude.ai organizations apart**

A listing from the Claude Compliance API can mix kinds of organization. Claude Console organizations are marked `claude_platform`, while claude.ai organizations are marked `claude_enterprise` on the Enterprise plan and `claude_team` on the Team plan. Anything else, including a claude.ai organization on a different plan, shows `null`. These values appear in each record's `organization_type` field. Because the set may grow, client code should route unknown values down its `null` path.